**Refactoring note: one Python helper that always sends `diagnostics`**

Scattered call sites make it easy to forget the cache diagnostics opt-in on some Claude API requests. Cache diagnostics compares consecutive requests to explain prompt cache misses, and the `diagnostics` object is what switches it on. A request without the object leaves no fingerprint, so the request after it has nothing to be compared with. Routing every call through one helper in the Anthropic Python SDK removes that gap.

```python
import anthropic

client = anthropic.Anthropic()
SYSTEM = "You are an AI assistant analyzing a large document. <document>...</document>"

def ask(messages, previous_id):
    return client.beta.messages.create(
        model="claude-opus-5-6",
        max_tokens=1024,
        cache_control={"type": "ephemeral"},
        system=SYSTEM,
        messages=messages,
        diagnostics={"previous_message_id": previous_id},
    )

question = {"role": "user", "content": "Summarize section 1."}
r1 = ask([question], None)
r2 = ask(
    [
        question,
        {"role": "assistant", "content": r1.content},
        {"role": "user", "content": "Now summarize section 2."},
    ],
    r1.id,
)
```

The opening call passes `None`, which is sent as `"previous_message_id": null`. No earlier message exists yet, but the object still opts in and causes a fingerprint to be stored for that first turn.

The second call passes `r1.id`. The API files each fingerprint under the `id` of the response it belongs to, so the previous response's `id` is the value that finds it.

Because `model`, `system` and `cache_control={"type": "ephemeral"}` live inside the helper, they stay the same across turns and prompt caching stays enabled. The caller resends the earlier user message, Claude's reply as `r1.content`, and the new question. The same `diagnostics` argument works with `client.beta.messages.stream(...)`.